Is there a way to delete an agent on Claude Models on Google Cloud (Anthropic managed)? There is not; archiving is the available option. The request to send is `POST /v1/agents/{agent_id}/archive`. A caller holding `roles/claude.user` or `roles/claude.admin` can make it, and one holding only `roles/claude.viewer` cannot. The difference comes from a single Google Cloud IAM permission that the first two roles bundle, `agents.archive`.